A real-estate analytics team wrote its own dispatcher to start several agent sessions, one per neighborhood, and stitch the results together. They would like to delete that code.

Claude Managed Agents (beta) turns a lead agent into a coordinator through the `multiagent` parameter of `client.beta.agents.create`. The block has `"type": "multiagent_20261001"` and two sub-blocks. `subagents` covers delegation to agents in separate threads, each with its own context. `workflows` covers workflow runs, which handle work with many pieces better. Each is set to `"type": "enabled"`:

```python
lead = client.beta.agents.create(
    name="Research lead",
    model="claude-opus-5-6",
    multiagent={"type": "multiagent_20261001",
                "subagents": {"type": "enabled", "predefined_agents": [{"type": "self"}]},
                "workflows": {"type": "enabled"}},
)
```

The coordinator receives delegation tools automatically and decides when to use them. The team's Python client creates one session and reads one stream. The `system` prompt should say when to start a workflow run.